During her first month on an integrations team, a junior programmer finds two places in the Zoom plugin for Claude that could tell her about API paths: a reference file and a folder of examples. She is writing a clinical notes client and asks which one to trust for exact spelling.

The plugin, partner-built and kept in Anthropic's knowledge-work-plugins repository, settles this in its Zoom Healthcare API reference, `skills/rest-api/references/healthcare.md`. That file says its endpoint methods and paths are generated from the official Zoom API Hub `paths` object, and that it is meant for endpoint discovery and inventory.

The rest-api skill's examples folder has a different job. The reference states: "Use `../examples/` for orchestration patterns, not as the canonical source of path names." She copies a path such as `/clinical_notes/notes/{noteId}` from the reference table, and turns to `examples/` only for patterns of orchestrating calls.